**Test step templates in the sox-testing skill: revenue and purchasing**

The sox-testing skill belongs to the finance plugin in Anthropic's knowledge-work-plugins repository on GitHub. It supports testing of SOX 404 internal controls over financial reporting. At step 5 of its workflow, the skill directs Claude to supply pre-built test step templates that match the control area under test. Templates exist for four areas: Revenue Recognition, Procure to Pay, Financial Close and ITGC, which stands for IT general controls.

The Revenue Recognition template covers the order-to-cash cycle in five steps. It begins by verifying that sales orders were approved and authorized, and then confirms evidence of delivery or performance. The third step tests the timing of revenue recognition against the terms of the contract. The fourth verifies that pricing is accurate to the contract or price list, and the last tests whether credit memos were approved and valid.

Procure to Pay, which covers procurement and accounts payable controls, also has five steps. The tester verifies purchase order approval and authorization limits, then confirms the three-way match. That match sets three items against one another: the purchase order (PO), the receipt and the invoice. The remaining steps test controls over changes to vendor master data, verify payment approval and segregation of duties, and test the controls that prevent duplicate payments.

Both templates open with a check that the originating order was approved, a sales order in one case and a purchase order in the other. The skill states that it does not provide audit or legal advice, and that qualified financial professionals should review all workpapers and assessments before they are used in audit documentation.